Wrapping the customer's words in `<request>` tags is how Anthropic's example routing prompt hands Claude the ticket to classify. The Python template does it with one line of an f-string:

```python
classification_prompt = f"""<request>{ticket_contents}</request>"""
```

The full template surrounds that line with the role, the output format, the valid intents and the examples, all inside the function `classify_support_request(ticket_contents)`. A PHP developer will see the same value named `$ticketContents`, while the Java, Go, C# and TypeScript versions call it `ticketContents`.